The log file from a failed build step is empty. A developer on a weather-alert app redirected the standard output of an `ant` CLI command to that file, the Claude API rejected the request, and no explanation was saved.

The explanation went to the other stream. When the Claude API returns an error, the `ant` CLI prints the method, URL and response status, followed by the response body. All of that is written to stderr, and the command exits with code 1. The developer therefore captures stderr and tests the exit code:

```bash
ant beta:agents retrieve --agent-id "$AGENT_ID" > out.txt 2> err.txt
if [ $? -eq 1 ]; then cat err.txt; fi
```

After an API error, `err.txt` begins with the method, URL and status, such as `404 Not Found`, and the body follows.